Henrik's company, a travel booking service, uses Claude Models on Google Cloud (Google managed). He is recreating an exercise from a course on scoring prompts, and the judge step will not run in his environment.

The exercise comes from the "Build a minimum viable eval" lesson of the Claude Academy course "Introduction to Evals", where an eval is a test on your own cases that gives you a number to decide from. The course's code calls the Claude API, and there is a condition for his platform. On Claude Models on Google Cloud (Google managed), the judge in that lesson runs only if the organization's policy allows structured outputs. Henrik's next step is to check whether his organization's policy permits structured outputs. If it does not, the judge from "Build a minimum viable eval" will not run there.